**Which Claude requests can use a sampling value of 0.3?**

Three conditions must all hold before the Claude API accepts this field:

```json
{"temperature": 0.3}
```

The API version has to be `2023-06-01`, thinking has to be off, and the model has to be Claude Haiku 4.5, Opus 4.5, Sonnet 4.6 or Opus 4.6. Turning thinking on for one of them leaves 1 as the sole legal `temperature`. Claude Opus 4.7, later models and Claude Mythos Preview are held to 1 as well, and answer 0.3 with a 400 error.